`computer_toolset_20260801` is the toolset that computer use on Claude Opus 5.5 requires on two platforms: the Claude API and Claude Models on Google Cloud (Google managed). On those platforms, the earlier `computer_20251124` tool returns a 400 error with this model. Amazon Bedrock differs, because `computer_20251124` keeps working there with Claude Opus 5.5.